When a decision in a Model Context Protocol (MCP) working group is blocked, it gets escalated to Core Maintainers with clear context. The person who escalates also posts the quarterly update, regularly checks the group's general direction with at least one Core Maintainer, and drives proposals through the Specification Enhancement Proposal (SEP) process until they are resolved. Keeping the charter's Active Work Items (the group's roadmap) current and feeding them into the project roadmap is part of the same role, the working group Lead.